A project coordinator asks Claude to list her teams in Microsoft Teams and gets a permission error. She disconnects and reconnects her work account twice, and nothing changes.

Reconnecting can't fix this in the Microsoft 365 connector. When Anthropic adds a permission to the connector, the feature that needs it fails with a permission error until the tenant, her company's organization in Microsoft Entra, approves it. Listing teams, for example, fails until `Team.ReadBasic.All` is approved. Microsoft doesn't show a consent screen again once the tenant has approved the connector, so signing in again adds nothing.

The fix comes from administrators. On Team and Enterprise plans, an Owner can run **Test permissions** in Claude. Alternatively, a Global Administrator can approve every permission the connector requests for **M365 MCP Server for Claude**.